`ip_allowlist_enabled` is a row in the effective organization settings response of Anthropic's Compliance API (`GET /v1/compliance/organizations/{org_uuid}/settings`). Two conditions must both hold for it to be `true`: the IP allowlist is on, and it contains at least one active range. The switch alone is not enough. The row works this way because the endpoint reports the state being enforced for the organization, not the configuration that was last stored.